`frameDomains`, a field of an MCP App's `_meta.ui.csp` content security policy, lists the origins that the app embeds in an `<iframe>`. It has an extra condition: listing an origin there is not sufficient, because Claude also has to allow that origin for the connector.

```json
"csp": {
  "frameDomains": ["https://editor.example.com"]
}
```